**Dot product or cosine similarity for Voyage embeddings?**

*Q: My habit is to always use cosine similarity, since dot product gets skewed by vector length. Does that hold for the Voyage AI embeddings used in Claude RAG pipelines?*

With Voyage vectors you can pick either one. According to the evaluation set in the Claude Cookbook's Retrieval Augmented Generation guide (July 2, 2024), which uses Voyage AI embeddings with an in-memory vector database, the similarity between two Voyage embedding vectors can be computed by dot product or by cosine similarity, and the two methods are equivalent. The reason is normalization: Voyage embeddings are scaled to length 1, so the length differences you are guarding against are absent. Keep in mind that the equivalence rests on that length-1 property of Voyage's vectors.